**I've run application security programs for years, and I want results that reflect how my organization ships software. Am I right that Rubrik Code Guardian lets a team feed in its own context?**

That's correct. Rubrik Code Guardian, the AI code security service powered by Claude, includes a feature named context-aware review. Its Claude Marketplace listing says a team can apply two kinds of context of its own, business context and repository context, so that results fit how that team builds and ships. The listing makes a related claim about the service as a whole: everything is grounded in the customer's own code, architecture and security context.